**Lost the original build of a plugin. Can I republish from the server's copy?**

*The laptop with our old zip is gone. I'd like that release back as a new version in Claude Enterprise.*

You can, under two conditions. The Plugins API serves a version's archive exactly as it was stored, so the file from `GET /v1/organizations/plugins/{plugin_id}/versions/{version}/content` can be uploaded unchanged through `POST /v1/organizations/plugins/{plugin_id}/versions`.

First, the plugin must be organization-owned and in a `manual` marketplace. A plugin in a marketplace synchronized from Git rejects the upload with `400`. Second, the archive has to meet the upload requirements that apply now. Downloading takes the `read:plugins` scope and uploading takes `write:plugins`. Confirm that the zip opens before you send it.